The `betas` argument is something you pass yourself when the Claude Python SDK clears a zero data retention (ZDR) eligibility mark. It carries `platform-efs-attestation-2026-11-05`, the same beta that set the mark on the end customer's user profile.

```python
import anthropic

client = anthropic.Anthropic()

profile = client.beta.user_profiles.update(
    "uprof_011CZkZCu8hGbp5mYRQgUmz9",
    policy_attestations={"efs_edc_20261119": None},
    betas=["platform-efs-attestation-2026-11-05"],
)

print(profile.policy_attestations)
```

Swap in your own `uprof_` ID. Before running it, stop sending this end customer's requests with ZDR, since the call leaves those requests as they are.